Mei, a recruiter's scheduling assistant, asks Claude in her team channel for open slots on her calendar and doesn't want to approve each reply by hand. She picks Allow on the prompt, and most answers appear right away, but one waits for her to look at it.

That is how Allow works in Claude Tag. The prompt appears before Claude uses personal connectors, the tools set up in her own Claude account, where this is available to her organization. With Allow, Claude posts its responses directly. It first checks each response and holds any that look sensitive for her to review.

The check can miss things, and whatever posts is visible to everyone in the channel. If Mei wants to see every response before it posts, the choice for that is Allow with review.